# How to use the MCP discovery cache in Claude Code

The discovery cache lets Claude Code load the tool list of a remote HTTP or SSE Model Context Protocol (MCP) server from a copy saved in a previous session. It requires Claude Code v2.1.221 or later and applies to servers you have used before.

**1. Turn it on.** The cache is off by default unless a gradual rollout has enabled it for your account. Set `MCP_DISCOVERY_CACHE=1` to enable it, or `MCP_DISCOVERY_CACHE=0` to opt out of the rollout. Before v2.1.238, the cache was on by default.

**2. Confirm it is in use.** Open `/mcp`, a server's menu there, or the `/plugin` manager. A server loaded from the cache shows a status such as:

```
cached 2h ago · connects on first use · 5 tools
```

Those tools are available from your first message.

**3. Exclude a single server.** Set `discoveryCache` to `false` in that server's configuration:

```json
{
  "mcpServers": {
    "example": {
      "type": "http",
      "url": "https://mcp.example.com/mcp",
      "discoveryCache": false
    }
  }
}
```

**4. Discard a saved tool list.** In the server's menu in `/mcp`, selecting **Disable** or **Clear authentication** discards the server's cache entry. **Reconnect** does the same when the server is connected or failed. After the entry is discarded, the next connection fetches the tool list from the server instead of from the cache.

One case behaves differently: choosing **Reconnect** on a server whose status is `cached` connects it immediately and keeps the cache entry.